A platform engineer wants colleagues to type one short word at the Claude Code prompt to bring up her team's panel, without remembering a script path.

A Claude Code mod can add a slash command for this. The mod's entry module exports a function `register(on)`, and `on` attaches handlers to events. To add `/gallery`, she registers the command when the session starts, in JavaScript:

```javascript
export function register(on) {
  on('session.start', async ($, e, next) => {
    await $.command.register({ name: 'gallery', description: 'Open the sample pane' })
    return next(e)
  })
}
```

The `name` in this call is written without the slash, and the handler finishes with `return next(e)`. This code adds the command. What the command does when someone types it goes in a separate handler for the `command.run` event, attached in the same `register` function.